**I tried `AsyncTools: true` when creating a Claude Managed Agents session in Go and the compiler rejected it. Isn't it a boolean?**

It's a union type. The `AsyncTools` field of `anthropic.BetaSessionNewParams` takes an `anthropic.BetaManagedAgentsSessionAsyncToolsParamsUnion`. To enable async tools on the new session, set its `OfEnabled` variant to a pointer to an empty `anthropic.BetaManagedAgentsSessionAsyncToolsEnabledParams` struct:

```go
session, err := client.Beta.Sessions.New(ctx, anthropic.BetaSessionNewParams{
    Agent: anthropic.BetaSessionNewParamsAgentUnion{
        OfString: anthropic.String(agent.ID),
    },
    EnvironmentID: environment.ID,
    AsyncTools: anthropic.BetaManagedAgentsSessionAsyncToolsParamsUnion{
        OfEnabled: &anthropic.BetaManagedAgentsSessionAsyncToolsEnabledParams{},
    },
})
if err != nil {
    panic(err)
}
```

The setting goes into the Go SDK's beta call `client.Beta.Sessions.New`, next to `Agent` and `EnvironmentID`. Here `agent` and `environment` are objects you created earlier and reference by ID.